**Which Claude models have their own prompting guide?**

*Which models get dedicated prompting advice? I can't find anything titled for Claude Mythos.*

Anthropic publishes eleven model-specific prompting guides, each covering where that model behaves differently:

- Claude Fable 5.2, Claude Fable 5.1 and Claude Fable 5
- Claude Sonnet 5.6, Claude Sonnet 5.5 and Claude Sonnet 5
- Claude Opus 5.6, Claude Opus 5.5, Claude Opus 5 and Claude Opus 4.8
- Claude Haiku 5.5

The Mythos models share the Fable guides by version number. "Prompting Claude Fable 5.2" also applies to Claude Mythos 5.2, the Fable 5.1 guide to Claude Mythos 5.1, and the Fable 5 guide to Claude Mythos 5. Read your model's guide first, then the general techniques in "Prompting best practices".